Streaming refusals, where a safety classifier stops a Claude response mid-stream and it ends with `stop_reason` `"refusal"`, are available through the Messages API for all models on Amazon Bedrock, Amazon Bedrock (bedrock-runtime), Claude Models on Google Cloud (Anthropic managed), Claude Models on Google Cloud (Google managed) and Microsoft Foundry. On these five platforms the Messages API is the only API listed. Managed Agents support for streaming refusals is listed only for the Claude API and Claude Platform on AWS, in beta.